**Q: A server I'm testing never sends `isError` on its MCP tool results. How do I tell whether the call worked?**

Treat those calls as successful. `isError` is an optional boolean on `CallToolResult`, the result of a `tools/call` request in Model Context Protocol (MCP) version 2026-07-28, and it says whether the tool call ended in an error. When the server doesn't set it, the value is assumed to be false, which means the call succeeded.

Your client should handle a missing `isError` and an explicit `"isError": false` in the same way. A value of `true` is what signals that the tool call ended in an error. Servers may write `false` explicitly or omit the field for a successful call.